**Q: I've built long-document prompts before and usually ask for economy. Am I right that the final step of Anthropic's initiating-coverage skill does the reverse and tells Claude not to conserve tokens?**

Yes. The instructions for Task 5 (Report Assembly), in the equity-research plugin of the financial-services repository, include a heading that reads "SPARE NO TOKENS OR EFFORT." Claude is told to use the entire token budget if needed and to write every section of the final report in full, with no summaries or placeholders. It is also told to embed every chart from Task 4, all 25-35 of them, throughout the document, and to extract every financial table from the Excel model without skipping any, for 12-20 tables in total.